An agent picking up a triaged ticket finds additional context, reproduction hints for bugs and escalation triggers under Internal Notes. The customer-facing draft, which acknowledges the problem, sets expectations and offers a workaround when one exists, sits under Suggested Initial Response. Facts about the case appear under Key Details:

```
- **Customer:** [Name/account if known]
- **Impact:** [Who and what is affected]
- **Workaround:** [Available / Not available / Unknown]
- **Related tickets:** [Links to similar issues if found]
- **Known issue:** [Yes — link / No / Checking]
```

All three sections belong to the template of the ticket-triage skill in Anthropic's customer-support plugin.